An infrastructure engineer at a warehouse-robotics firm is writing a command-line helper with five subcommands for the company's registered encryption keys: add, list, show, edit and remove. Each subcommand's help text should name the access it needs.

On Claude Models on Google Cloud (Anthropic managed), an organization's encryption key registrations map to five IAM permissions:

| Subcommand | Route | Permission |
| --- | --- | --- |
| add | `POST /v1/organizations/external_keys` | `externalKeys.create` |
| list | `GET /v1/organizations/external_keys` | `externalKeys.list` |
| show | `GET /v1/organizations/external_keys/{external_key_id}` | `externalKeys.get` |
| edit | `POST /v1/organizations/external_keys/{external_key_id}` | `externalKeys.update` |
| remove | `DELETE /v1/organizations/external_keys/{external_key_id}` | `externalKeys.delete` |

Editing uses `POST` on the key's own path. Of the three predefined roles, only `roles/claude.admin` includes these permissions, so even list and show return HTTP 403 for someone holding `roles/claude.user` or `roles/claude.viewer`.